**Federation variables or the profile on disk: who wins now?**

*Our build runners have both. I recall the saved profile taking priority in the Anthropic SDKs.*

Your memory fits the older releases. TypeScript `@anthropic-ai/sdk` v0 ranked the active on-disk profile ahead of the workload identity federation variables. Python `anthropic` v1 did the same under a condition: `ANTHROPIC_CONFIG_DIR` was set or an `active_config` file existed.

In Python v2 and TypeScript v1, which use Claude API version `2026-10-21`, the federation variables come first and the active profile is the last place checked. This order matters only when no credential is passed in code.

For a Python runner that should stay on its profile, name that profile in `ANTHROPIC_PROFILE`, which ranks above the federation variables.